# Comparison: which Claude Opus 5.6 changes reach which starting model

Teams moving Messages API code to Claude Opus 5.6 (`claude-opus-5-6`) face different amounts of rework depending on the model they leave. This table matches four changes to the starting models for which they are called out.

| Change on Claude Opus 5.6 | Starting models |
| --- | --- |
| 30-day data retention requirement | Claude Opus 4.1 through 5.5; Claude Sonnet 5, 5.5 and 5.6 |
| Thinking can't be disabled | Claude Opus 5, 4.8, 4.7, 4.6, 4.5, 4.1; Claude Sonnet 5 |
| Computer use toolset changes the agent loop | Claude Opus 5, 4.8, 4.7, 4.6, 4.5, 4.1; Claude Sonnet 5 |
| Advisor tool (beta) returns encrypted advice | Claude Opus 4.8, 4.7, 4.6; Claude Sonnet 5 |

**Retention** has the widest reach. Claude Opus 5.6 is a Covered Model and none of the listed starting models is. It requires 30-day retention unless the organization is eligible to use it with zero data retention (ZDR). On the Claude API, a request that misses the requirement returns a 400 error.

**Disabled thinking** fails with a 400 error. Sending `thinking: {"type": "disabled"}` returns:

```text
"thinking.type.disabled" is not supported for this model. Use "thinking.type.adaptive" and to minimize thinking, set "output_config.effort" to "low".
```

**Computer use** has one rule for every starting model: declare `computer_toolset_20260801`, since an earlier tool version can return a 400 error. The table row marks the migrations where the agent loop changes as well.

**The advisor tool (beta)** likewise has a universal rule: the API rejects Sonnet models, Haiku models and Opus models before Claude Opus 5 as advisors. All supported advisors encrypt their advice, so the listed migrations must update code that reads the advice text.